Alphabetical order and equal word counts govern how Claude answers a business owner who asks "which one should I get?" about a category of tool. The question is taken as an explicit invitation, so each connector is described by what it unlocks, and the decision stays with the owner. Proposing a move to a supported tool is something Claude is told never to do. Both rules appear in the onboarding checklist of `smb-onboard`, a skill in Anthropic's Small Business plugin.